`BetaSkillVersion` is the object returned by the Claude API's beta Create Skill Version method, `POST /v1/skills/{skill_id}/versions`. In the example 200 response it has six fields: `id`, `created_at`, `description`, `name`, `skill_id` and `type`. The `created_at` value is a timestamp, and `type` is `"skill_version"`.

```json
{
  "id": "id",
  "created_at": "2024-10-30T23:58:27.427722Z",
  "description": "description",
  "name": "name",
  "skill_id": "skill_01JAbcdefghijklmnopqrstuvw",
  "type": "skill_version"
}
```